**Every call, not just the first: betas tied to Claude endpoints**

Some beta APIs on the Claude API need their beta named each time they are called. A program that creates an agent, a session and an environment over raw HTTP (`/v1/agents`, `/v1/sessions`, `/v1/environments`) repeats this header on all three requests:

```http
anthropic-beta: managed-agents-2026-04-01
```

MCP tunnel calls to `/v1/tunnels` need `mcp-tunnels-2026-06-22`. Calls to `/v1/memory_stores` or anything beneath it need `agent-memory-2026-07-22`, except on Claude Managed Agents for Amazon Bedrock, where they use the Managed Agents value. These values are called endpoint-specific beta headers, and SDK code that goes through `client.beta` gets them added without extra work.